**I have our Claude for Government bootstrap address, but I can't find anywhere in Claude Desktop to type it. Where is that setting hiding?**

It sits behind Developer Mode. The bootstrap address points Claude Desktop at Claude for Government, and on a single machine you enter it like this:

1. Open the app, and do not sign in.
2. From the Help menu, turn on Developer Mode.
3. From the Developer menu, open Configure Third-Party Inference.
4. In the configuration window, select Source and enter the bootstrap address.
5. Leave the other settings as they are, and apply the changes.

The app then restarts, and you can choose Sign in with your organization. You need administrator rights for this pilot setup.